The developer of a real-estate listing writer has built a tracing pipeline specifically for Claude calls. She wants to hand it directly to the client that makes those calls and keep that client's tracing settings together in one place.

The Anthropic TypeScript SDK accepts an `openTelemetry` option in the client constructor for this. Its `tracerProvider` field takes an explicit OpenTelemetry tracer provider, the object that creates spans (records of operations). The content mode setting lives one level deeper, at `traces.contentMode`, and is set to `"content"` in this example.

```typescript
import Anthropic from "@anthropic-ai/sdk";
import {
  ConsoleSpanExporter,
  SimpleSpanProcessor,
  TracerProvider,
} from "@opentelemetry/sdk-trace";

const provider = new TracerProvider({
  spanProcessors: [new SimpleSpanProcessor({ exporter: new ConsoleSpanExporter() })],
});

const client = new Anthropic({
  openTelemetry: { tracerProvider: provider, traces: { contentMode: "content" } },
});
```

Both fields belong inside `openTelemetry`, with `contentMode` nested under `traces` and `tracerProvider` sitting beside `traces`.